At a video game studio, employees have been copying their claude.ai conversations into a shared folder by hand whenever an eDiscovery (electronic discovery) export comes up. A tools programmer wants to replace the copying with a script.

If the studio is a Claude Enterprise organization, the Compliance API covers this. Its content endpoints retrieve and delete claude.ai chats, file uploads, projects and project attachments, and they are available only to Claude Enterprise organizations. They support three kinds of work: eDiscovery exports, data loss prevention (DLP) enforcement and account-deletion responses. A script would begin at `GET https://api.anthropic.com/v1/compliance/apps/chats` with a Compliance Access Key that has `read:compliance_user_data`.

The studio's engineers also work in Claude Code. Transcripts of sessions in apps such as Cowork and Claude Code fall under session transcript retrieval, which is covered separately from these chat, file and project endpoints.